**What `claude self-hosted-agent-proxy download` does**

`claude self-hosted-agent-proxy download` is the Claude Code command that obtains the self-hosted Agent Proxy, which is in public beta. It works in two stages. First it prints the license notice and the beta notice. Then it downloads the proxy version pinned by the Claude Code installation that ran the command, which on a Linux VM is the `claude` of the proxy's account:

```bash
sudo -u agent-proxy -H /var/lib/agent-proxy/.local/bin/claude self-hosted-agent-proxy download --key-file /etc/agent-proxy/agent-proxy-key
```